After someone deletes a Slack channel and creates it again, the identity tokens Claude Tag presents for it through Federated agent access carry a different agent ID, because the recreated channel gets a new agent. The underlying rule is one channel per agent, apart from cases like a public channel that is shared with another workspace in an Enterprise Grid. The ID in question is the `cagt_` value at the end of the token's `sub` claim.